**Q: My understanding is that AI coding at Datadog isn't limited to a pilot group, and that most of it runs through Claude Code. Is that right?**

Yes on both counts, according to the claude.com article on Datadog dated July 21, 2026. It reported that all of Datadog's engineers used AI coding tools for production code, and that Claude Code drove at least two-thirds of that use. The two-thirds figure is a minimum, and it refers to Claude Code's share of the AI-assisted production coding. With Claude Code, the engineers generated personalized flows in their software development lifecycle, covering work from targeted bug fixes up to building entire systems.